A secondhand marketplace calls Claude Sonnet 5 in two places. One call tags a listing with a category while the seller waits on the upload screen. The other writes nightly summaries of buyer feedback, where the monthly bill is the main worry. Both run at default settings.

The two lower levels of the effort parameter, which trades intelligence for speed and cost, map onto these jobs. On Claude Sonnet 5 the default is `high`.

The summaries fit `medium`. It is good for cost-sensitive use cases that need to cut token usage and can give up some intelligence to do so.

The tagging call fits `low`. That level should be reserved for short, scoped tasks and for latency-sensitive workloads that are not intelligence-sensitive. Picking a category while someone waits meets that description, provided the choice doesn't demand much judgment.